**I assumed I'd have to pay for a benchmark run to get any real latency numbers for my Claude API integration. Is that right?**

No. If your application already logs its Claude API calls, you have real measurements with no additional API spend. Two things matter in those logs: a timestamp record for each call, and the `usage` object that came back with each response. Roll them up per task, so that a task made of several model calls is viewed as one unit of waiting. A timed baseline run is the billed option and the most expensive place to look, so read the logs and the request-building code before paying for one.